### `time.monotonic()` check or `asyncio.wait_for()` wrapper

`time.monotonic()` and `asyncio.wait_for()` each supply a hard wall-clock limit for Python code polling Claude Managed Agents events. With the first, the loop compares the clock against a deadline and exits explicitly. With the second, the polling work is wrapped as a whole. They matter because `requests` and `httpx` read timeouts reset on every byte. The five-minute figure below is just an example.

```python
import time

deadline = time.monotonic() + 300
while True:
    if time.monotonic() > deadline:
        break
    events = client.beta.sessions.events.list(session_id=session.id)
    ...
```